**Q: `FlexibleOrchestrator`: what do I pass in, and which method runs everything?**

`FlexibleOrchestrator` is the Python class in the Claude Cookbook orchestrator-workers recipe (December 19, 2024) that coordinates a planning LLM and its worker LLMs. The constructor takes two prompt templates, `orchestrator_prompt` and `worker_prompt`, plus an optional `model` that defaults to `MODEL`, which is `"claude-sonnet-5-5"`. The coordination logic lives in `process(task, context=None)`, which calls the orchestrator first and the workers afterward.

```python
orchestrator = FlexibleOrchestrator(
    orchestrator_prompt=orchestrator_prompt,
    worker_prompt=worker_prompt,
)
result = orchestrator.process(task)
```

Here `orchestrator_prompt`, `worker_prompt` and `task` are strings that you supply. `context` is an optional dictionary. The method returns a dictionary with the keys `"analysis"` and `"worker_results"`.